AppFolio's Claude-powered messaging system, Realm-X Messages, was used by beta customers who are property managers. Those beta customers reported saving about 11 hours per week on communications alone. Anthropic's case study also states that the system saved an average of 26 seconds per message while ensuring appropriate tone and context.